**A tool for scientific and regulatory engineering workflows**

To speed up scientific and regulatory engineering workflows, Anthropic recommends that life sciences organizations explore Claude Code. That product is also one of three routes through which these organizations can access Claude, alongside Claude for Microsoft 365 and Claude Cowork. The recommendation and the list of routes both come from Anthropic's Enterprise AI Transformation Guide for Life Sciences.